# Upgrade checklist: plugin hooks on SSH hosts and Claude Desktop 19.56994.0

This checklist is for administrators whose users open SSH remote sessions, in which Claude Desktop runs the Claude Code engine on a host and can copy plugins' hooks there.

**What differs by version.** In versions before Claude Desktop 19.56994.0, a key on the device such as `pluginConfigs`, `blockedMarketplaces` or `disableSideloadFlags` stops Claude Desktop from copying any plugin's hooks. From 19.56994.0, Claude Desktop can copy the hooks that Claude Code runs on the device even with such a key set.

**Before devices update**

- [ ] Find out whether you rely on one of those device keys to keep all plugin hooks off hosts.
- [ ] If you do, set `allowManagedHooksOnly` or `disableAllHooks` to `true` in Claude Code managed settings first. Set on each device, either key means that no `hooks` directory is copied to any host.
- [ ] Tell users about the local effect. On the device, plugins' and users' hooks also stop in Claude tab sessions and local Code sessions.
- [ ] Choose between the two keys. `allowManagedHooksOnly` exempts plugins that the managed settings themselves turn on. `disableAllHooks` also stops the hooks defined in the managed settings of the device or host where you set it.
- [ ] Follow the procedure for adding a key to Claude Code managed settings, because new managed settings can replace Claude Desktop's policy, sandbox included.

**After the key is deployed**

- [ ] Remember that a device-side change to either key covers only sessions started after it.
- [ ] End the engine on the host for every session that was already running and whose hooks must stop. The same step applies after turning off or removing a plugin on the device: new sessions start without it, but running sessions can keep its hooks.